**A customer clicks to link their Claude organization, and the first step fails**

Leave the browser where it is. In Claude Platform's Linked billing beta, a person with the Admin or Billing role in the customer's Claude organization approves your app, which connects that organization to one of your user profiles. The redirect that takes this person to approve must be skipped if the step the flow starts from has failed. That step is the pushed authorization request.